Claude Tag should be given work in the channel that the work belongs to, and the work should stay there. This habit is called working where the team works. It lets colleagues see the work, correct it and continue it. It also means that whatever Claude learns in that channel helps everyone in it, since Claude Tag keeps notes about how the channel works.